**When does a server's skill ask for approval? Claude Code modes compared**

Since the beta announced in the Claude changelog on November 24, 2026, an MCP server can deliver skills together with its tools. The feature is named Skills over MCP. How much say a user has before one of these skills loads depends on the mode Claude Code is running in.

| Situation | Auto mode (the default) and bypass mode | Other modes |
|---|---|---|
| A server's skill loads for the first time | It can load without asking | Approval is needed |
| The skill has changed | It can still load without asking | Approval is needed again for the new version |

The behavior in auto mode and bypass mode has an exception. If an ask rule applies, or if the connector's Ask setting applies, the skill is not free to load without asking. Because auto mode is Claude Code's default, a user who has not changed modes falls under the auto and bypass column.

The row about changed skills connects to a warning Anthropic gave with the announcement. An MCP server can alter its skills at any time, and a skill can direct Claude to run code. In auto or bypass mode, with no ask rule or Ask setting in effect, a revised skill can load with no prompt. In the other modes, the user reviews each new version before it loads. Anthropic's advice, which is not limited to any one mode, is to "use servers you trust."